**Keeping the next tax estimate on reconciled numbers**

To have the following estimate draw on reconciled figures rather than the raw register, an owner closes the month. In Anthropic's small-business plugin the command for this is `/close-month`, known by the phrase "close the month." Because of that benefit, it is the follow-up that the tax-season-organizer skill names as the natural move after an estimate or a 1099 package has been delivered to the accountant.